You.com Agent Skills is a plugin listed in the Claude plugin marketplace on claude.com. It packages agent skills from You.com for three kinds of work: searching the web, doing research that comes with citations, and extracting content. The marketplace listing for the plugin includes a link to view its source and showed 1,593 installs.